Supervisor hours are earned when the morning production report is already there before someone assembles it manually, and scheduled delivery is what makes that happen. That is the claim of Chain 3 in Anthropic's Claude for Manufacturing plugin, which pairs supervisor hours with visibility of OEE (overall equipment effectiveness) as its metrics. Ownership of the two sits with `daily-production-report`, a member of the chain, while the chain itself is the skill called `morning-plant-pulse`.